**Briefing: keeping a review report accurate about its own data**

The review-reputation skill in Anthropic's Small Business plugin sets rules for how Claude presents ratings, coverage and customer feedback. Four of them keep the report from claiming more than its data supports.

*Ratings stay per platform.* Google and Yelp draw different populations of reviewers, so an average of the two is a number that exists nowhere, and the owner may repeat it to a customer or put it on a truck. Claude is told to list each platform with its review count, as in the skill's example:

> Google: 4.3 (34 reviews), down from 4.6 last quarter.
> Yelp: 4.0 (11 visible). Different reviewer pools — not averaged.

*Scrapes are labeled partial.* Public review pages paginate, truncate and reorder, so a report drawn from page one can miss new complaints on page two. The skill's sample label is "Yelp (web, partial): 6 — page shows most recent only". Claude then asks once for an export, which the skill says takes the owner two minutes and fixes every run afterward.

*Skipped data is named.* The skill says PayPal's disputes API throttles aggressively on date windows with many disputes. At the first rate-limit error, Claude is to skip PayPal without silent retries, record `PayPal: rate-limited — not included` in the report's Sources section, carry on with the other connectors, and mention that a narrower date window can be tried.

*Themes carry real words.* Each feedback theme is backed by verbatim customer quotes tagged with their origin, such as Gmail or Zoho Desk. The owner needs the customers' actual words, and the skill holds that paraphrase destroys the report's credibility.